**How much of my OAuth plumbing can serve both Linked billing and signing in with Claude?**

A good share of it. The two features have these in common: OAuth endpoints, client authentication, token requests, lifetimes, redirect URI rules, and the definitions of terms.

Signing in with Claude (beta) also has values and rules of its own, and where one of them differs from the shared OAuth rules, the sign-in rule applies to sign-in requests. Two examples show what that looks like. Sign-in requests leave out `connection_type`, `connection_auth_target`, and `user_profile_id`. Sign-in also has its own refresh rules, under which each refresh replaces the `refresh_token` and the old one stops working with no grace period. Keep such differences in a sign-in-specific code path.